A freelance translator has the monthly recap in Claude. She did several hours of work this month in temporary conversations started with the ghost icon, and she wants to know how those hours relate to her recap.

Those conversations are incognito chats, which aren't saved to chat history or to Claude's memory. The monthly recap is designed to leave incognito chats out. There is one qualification for people who have the monthly recap: Anthropic still records the time they have Claude open, and that includes time spent in incognito chats.

For the translator, the two points hold together. The recap is built to exclude her incognito conversations, while the time she had Claude open during them is still recorded.